**Should I just tick every scope on my Compliance Access Key?**

*Selecting all four seems simplest, and then the key works for whatever we build on the Claude Compliance API. Bad idea?*

Give each key the smallest set of scopes its integration needs. Two common cases show how little that can be.

An audit pipeline that only reads the Activity Feed needs one scope, `read:compliance_activities`. An eDiscovery tool that reads chats and files and never removes them has no use for `delete:compliance_user_data`, so leave that scope off.

Extra scopes carry real power. With `read:compliance_user_data`, a key can read every chat, file, project and session transcript in the organizations it covers, and with the delete scope it can permanently remove chats, files, projects and code artifacts.